Devices, apps, alarms, logs and project data are the things in IronFlock that a user can work with from Claude. The tool that opens them up is a Claude marketplace plugin, which links Claude to cloud-hosted IronFlock once the user signs in through a browser. That plugin carries the same name as the service it connects to: IronFlock.